A volunteer who maintains the website for a community choir has added a feature that sends rehearsal reminders to Zoom chat. The menu where members should choose a chat room comes up empty, and he can't get the app to retrieve the rooms.

The first thing to check is whether the app has the `chat_channel:read` scope. A scope is a permission granted to an app. According to the team-chat skill of the Zoom plugin, a partner-built Claude plugin in Anthropic's knowledge-work-plugins repository on GitHub, many "can't list channels" issues with the Zoom Team Chat API come from a missing `chat_channel:read`.

The skill says many of these issues, which leaves room for other causes. If the scope is absent, he should add it and try listing channels again. The plugin's `/setup-zoom-oauth` workflow helps choose the auth model, scopes and redirect flow for a Zoom app.